**Memo to developers on an Enterprise plan: three Claude Code changes from September 2026**

**Picking an environment.** With Claude Code 2.1.277 (September 18, 2026), the environment picker in Claude Code on the web was split into a Personal section and an Organization section. The split applies to Team and Enterprise plans. Admins also became able to share a personal environment with the organization.

**Changing an environment.** If you open an organization environment from the Code tab, you get a summary that you can read and cannot edit. This began in 2.1.277 for Team and Enterprise plans. Editing lives under Admin settings → Cloud environments, so that is where a requested change has to be made. When you write to an admin, use the current label as well: the admin Claude Code setting once called "Web" was renamed "Cloud sessions" in the same release.

**Checking auto mode.** One day later, Claude Code 2.1.278 (September 19, 2026) added a row named `Auto mode server` to `/status`. It tells you whether the auto mode classifier for the session you are in runs on the server. The row matters to Enterprise users because that release made the server-side classifier their default, and that classifier does not charge for classifier overhead. Claude Code warns on a billed fallback.

To see which version you have installed, run:

```bash
claude --version
```